`"aws:PrincipalAccount": "804820989669"` is the line added for Enterprise Frontier Safeguards (EFS, in beta) customer-owned storage to a resource control policy (RCP) statement that denies outside principals. It sits beside the organization ID:

```json
"Condition": {
  "StringNotEqualsIfExists": {
    "aws:PrincipalOrgID": "o-exampleorgid",
    "aws:PrincipalAccount": "804820989669"
  },
  "BoolIfExists": { "aws:PrincipalIsAWSService": "false" }
}
```

Its effect is broad: all principals in Anthropic's AWS account are exempt, for each action and resource within the statement's reach. Where the statement lists accounts under that key already, append the ID to the list and don't write a second line.